`AuthorityKeyIdentifier` is a required extension on a server certificate that you issue for an MCP tunnel in Claude Enterprise. It must be present, and its value must match the `SubjectKeyIdentifier` of the certificate authority (CA). `ExtendedKeyUsage` follows a conditional rule: the server certificate can leave it out, but when the extension exists it must include `serverAuth`.